If zero data retention (ZDR) is a requirement for a workload, giving its agent persistent memory through Claude Managed Agents does not meet it in the general case. Eligibility is granted only to self-hosted Managed Agents under Legacy ZDR. Sessions in Managed Agents hold state, with transcripts that remain until deleted. The feature affected here is memory stores, the beta resource for cross-session memory, which is listed as not eligible for ZDR outside that exception.